**Q: Do I have to write my own pagination loop to get every invite or API key from the Claude Admin API in Python? We have far more than fit in one response.**

A plain `for` loop is enough. In the Python SDK, the Admin API list calls for users, invites, workspace members and API keys request more pages on their own as you iterate.

```python
client = anthropic.Anthropic()

invites = client.organization.invites.list(limit=10)

for invite in invites:
    print(f"{invite.id}: {invite.email} ({invite.status})")
```

One consequence is that `limit` controls how many items each page holds, and it does not bound the total number of results. The same holds for `client.organization.users.list`, `client.organization.workspaces.members.list` and `client.organization.api_keys.list`. If you want only a fixed number of items, stop iterating yourself once you have them.